**My Agent Skill triggers rarely. Can its SKILL.md be as long as I like?**

*Since Claude only opens the file occasionally, I assumed length was basically free.*

Length is free only until the file is opened. Claude does read `SKILL.md` only when the Skill becomes relevant, but from that moment each of its tokens competes with other content for the context window. The window is a public good, shared with everything else Claude needs: the system prompt, the conversation history, the metadata (name and description) of other Skills, and the actual request.

Rare triggering reduces how often the cost arrives, and it does nothing about the competition once the file is loaded. Keep `SKILL.md` concise for the conversations in which it does get read.